A help-desk software vendor wants messages from Anthropic's safety monitoring to become tickets automatically. The developer needs to know the shape of the file, and why one sample links to no case.

In Enterprise Frontier Safeguards (beta) on Claude Platform, that file is a Safety Notice, a message about Safety Cases (requests to investigate flagged messages). Its fields map onto a ticket:

- `schema_version` and `created_at`
- `id`: starts with `rvn_` and names the file
- `case_ids`: the related Safety Case IDs
- `kind.type`: `response_requested`, `warning`, or `question`
- `message`: up to 2,000 characters, never quoting a Transcript (the copy of a prompt and response)
- `respond_by`: when Anthropic asks for an answer, or `null`

An empty `case_ids` list isn't an error. It means the notice concerns the organization as a whole. The integration can route on `kind.type` and use `message` as the ticket body.